Getting `null` for `guest_policy` or `enabled` from a Claude Tag API `GET` means the response shows stored values and the channel or workspace doesn't store that setting. To see what actually applies after inheritance, with those two settings never `null`, add the query parameter `include_inherited` with the value `true` instead of its default `false`. It works on any `GET` that returns channels or workspaces and is named `includeInherited` in the Java and PHP SDKs and `IncludeInherited` in C# and Go. Only Claude Enterprise organizations can use this beta API.